Kofi is writing a terminal assistant for his game studio. He wants answers to appear as they're written, with a short status line whenever the agent calls a tool.

The TypeScript Claude Agent SDK supports this with `includePartialMessages: true` and one boolean, `inTool` (`in_tool` in Python), that records whether a tool call is underway. A `tool_use` start prints a status like `[Using Read...]` and sets the flag, text is written only while the flag is false, and `content_block_stop` prints "done" and clears a set flag:

```typescript
// let inTool = false; before the loop
const event = message.event;
if (event.type === "content_block_start") {
  if (event.content_block.type === "tool_use") {
    process.stdout.write(`\n[Using ${event.content_block.name}...]`);
    inTool = true;
  }
} else if (event.type === "content_block_delta") {
  if (event.delta.type === "text_delta" && !inTool) {
    process.stdout.write(event.delta.text);
  }
} else if (event.type === "content_block_stop") {
  if (inTool) {
    console.log(" done");
    inTool = false;
  }
}
```

A tool call cut off mid-stream gets no `content_block_stop`.